Marta owns the Claude Team plan for a small architecture studio. A draftsman left last month, she took him off the member list, and she assumed that wiped everything he had stored. It didn't. On Claude Team and Enterprise plans, removing a user from the organization leaves that person's account and data in existence; removal and deletion are separate actions.

To erase the draftsman's account and data for good, Marta has to make a request to Anthropic Support. Only an Owner or Primary Owner of the organization can ask for this. She should be certain before she does, because the deletion Support carries out is permanent and cannot be reversed afterward.